**What a cache point covers**

A cache point, written `{"cachePoint": {"type": "default"}}`, divides a request to Claude on Amazon Bedrock into two regions for prompt caching. The work Claude does on everything before the cache point is cached. Anything after it is not stored in the cache and is processed normally on each request. The usual prompt caching conditions still apply to the earlier region, including the minimum of 1024 tokens.